**Q: My understanding is that `/claim-chart` won't touch a matter that skipped intake. True?**

That's right. The `/claim-chart` skill in the litigation-legal plugin of Anthropic's claude-for-legal repository has a conflicts gate that it describes as unbypassable. Before building a chart, Claude is told to look for the matter's slug (its short identifier) in `~/.claude/plugins/config/claude-for-legal/litigation-legal/matters/_log.yaml`. If the matter isn't listed there, Claude is to refuse and send the user to `/litigation-legal:matter-intake`. The reason is that intake is the step that runs the conflicts check and writes the log row that `/claim-chart` reads.